While answering setup questions from memory, a career changer teaching himself law states a threshold figure that he has slightly wrong. The cold-start-interview skill of the law-student plugin, in Anthropic's claude-for-legal repository, is designed to catch such slips. When a user gives a specific rule citation, statute number, case name, deadline, threshold, jurisdiction or registration number, and it is something Claude can sanity-check, the skill tells Claude to check it before writing it into the configuration.

If the statement conflicts with Claude's understanding or with something the user pasted, Claude is to surface it: "You said the threshold is X; my understanding is Y — can you confirm which goes in the profile? `[premise flagged — verify]`" The user then confirms which version is saved. The skill's reason is that a wrong fact written into CLAUDE.md, the plugin's configuration file, propagates into every future output.